Luis maintains a recipe-planning agent as a freelance developer. Twice now he has patched a bug quickly, only to see the same bug come back after a later edit. He wants a way of fixing things that leaves a check behind.

The fix workflow in the MLflow Skills plugin addresses this through its order of steps: it writes regression tests before making changes to the agent. A regression test is a test meant to catch a problem if it reappears. The plugin's listing calls this a disciplined fix workflow, and the tests come first, with the edits following.

Luis can start it from Claude Code by typing "fix this agent issue", and the plugin sends the request to the appropriate skill. The plugin requires MLflow 3.8+.